An ecologist got a confident statistical answer from an AI last month and had no way to tell how it was reached. Since then she has redone every analysis by hand, which cancels any time saved. She would like to trust the help or at least be able to verify it.

The Claude Academy course AI Fluency for Scientists, in beta, addresses this among its three stated outcomes. Learners practice asking for answers that can be checked, with the code, assumptions and sources laid out. They also learn to hand off an entire workflow and then test whether the result deserves trust. The third outcome is getting help analyzing sensitive data while keeping the data itself unshared. For the ecologist, the first two skills speak directly to the hand-checking habit she has fallen into.